`DefaultClientOptions()`, from the `anthropic` package of the Go SDK v2 for the Claude API, is already applied inside `anthropic.NewClient`. Don't pass its result to `NewClient` as well. The credential it finds in the environment would then count as one you passed, and together with another credential option it makes every request from the client fail.

```go
// Defaults are applied already
client := anthropic.NewClient(option.WithAPIKey(apiKey))
```